**Q: Last I checked, Claude in Slack started fresh on every request and remembered nothing. Is that still true with Claude Tag?**

That describes the earlier Claude in Slack, which spawned a session per request and had no memory and no standing work. Claude Tag, which replaces it, differs on all three points:

- **Sessions:** each thread has one persistent session, shared with the channel.
- **Memory:** Claude Tag has per-channel memory, plus workspace notes shared from public channels.
- **Standing work:** it supports routines and channel watching.

These belong to the New version in the **Claude Tag version** setting. The earlier app appears in that setting as **Legacy (disabled)** and is retired.